`whsec_` is the prefix of the signing secret that Claude Managed Agents (beta) generates for a webhook endpoint. The secret is 32 bytes long and appears only once, at the moment the endpoint is created, so store it securely right then. Your server needs it to verify webhook deliveries, and you supply it by setting `ANTHROPIC_WEBHOOK_SIGNING_KEY` to that value. Secrets are not shared between endpoints. When a new endpoint replaces an old one, the variable has to be updated to the new endpoint's secret.